Changing the set of tools that Claude uses in Slack leaves a record. In Claude Tag, that set of access is a Bundle, and altering one records events that can be consulted afterward. An admin who manages Bundles through the Claude Tag API, a beta restricted to Claude Enterprise organizations, finds those events in the Claude Tag Activity Feed.